# Choosing the host and authentication for Update Session Resource

Update Session Resource is a beta Managed Agents endpoint that updates a resource attached to an agent session. Its route on the Claude API is `POST /v1/sessions/{session_id}/resources/{resource_id}`. The host, the credentials and the placement of the workspace ID depend on the platform through which you reach it.

**If you use the Claude API directly,** call `https://api.anthropic.com` and send `Authorization: Bearer $ANTHROPIC_API_KEY`.

**If you use Claude Platform on AWS,** the host includes your region: `https://aws-external-anthropic.$AWS_REGION.api.aws/v1/sessions/$SESSION_ID/resources/$RESOURCE_ID`. In curl, sign the request with `--aws-sigv4 "aws:amz:$AWS_REGION:aws-external-anthropic"` and `--user "$AWS_ACCESS_KEY_ID:$AWS_SECRET_ACCESS_KEY"`. The reference request also sends `x-amz-security-token: $AWS_SESSION_TOKEN`, and it passes the workspace as a header, `anthropic-workspace-id: $ANTHROPIC_AWS_WORKSPACE_ID`.

**If you use Google Cloud (Anthropic managed),** the project and the workspace ID belong in the URL path: `https://claude.googleapis.com/v1/projects/$ANTHROPIC_GOOGLE_CLOUD_PROJECT/locations/global/workspaces/$ANTHROPIC_GOOGLE_CLOUD_WORKSPACE_ID/invoke/v1/sessions/$SESSION_ID/resources/$RESOURCE_ID`. Authenticate with `Authorization: Bearer $(gcloud auth application-default print-access-token)`.

| Platform | Credential in the reference request | Workspace ID |
|---|---|---|
| Claude API | Bearer API key | Not sent |
| Claude Platform on AWS | SigV4 signature and session token | `anthropic-workspace-id` header |
| Google Cloud (Anthropic managed) | Bearer `gcloud` access token | URL path |

The endpoint defines three headers of its own, each marked optional: `anthropic-version` is a string, `anthropic-beta` is an array of AnthropicBeta values, and `anthropic-workspace-id` is a string. On all three platforms, the reference requests include `anthropic-version` and `anthropic-beta: managed-agents-2026-04-01`. Of the three reference requests, only the AWS one uses the workspace header.